**Q: We're an Enterprise customer, and my understanding is that someone has to switch on Claude's Apple Watch support before staff can use it. Is that correct?**

That matches how Anthropic launched it. On Enterprise plans, Claude for Apple Watch, which lets people talk with Claude from their wrist, was off by default at launch. The person who can turn it on is an owner. Enterprise is one of the supported plans, alongside Free, Pro, Max, Ultra, and Team, but it's the one for which Anthropic describes this default-off setting. One caveat applies apart from that setting: Claude for Apple Watch isn't available to some organizations, including those that have enabled HIPAA.